**Limiting access through a gateway that serves the Claude Office add-ins**

An LLM gateway that forwards more paths than Claude for M365 needs leaves those paths callable by users. The Anthropic API's file and batch endpoints are an example: the add-in sticks to the endpoints required by its `gateway_api_format`, yet a forwarded extra path still works for a user's token and runs on the provider credential that the gateway holds. An IT team narrows this reach by taking that credential from a workspace, account, or project dedicated to the gateway, and by exposing nothing but the format's required endpoints to a user's gateway token.